Before tightening anything, the maker of a telescope-session planner wants a number: how much worse do plans get if the Claude API discards reasoning whose preceding conversation was altered? He adds the `thinking-binding-controls-2026-08-01` beta header, reruns his tests and sees no difference.

His run never tested enforcement of the preserved-thinking prefix check, which verifies that the conversation before a replayed `thinking` block is unchanged. On a request that gets no error, the header alone drops nothing and merely records failures as `thinking_mismatch_allowed`. That mode is useful for finding history edits in production, and it does not measure cost.

The test must also set the field, whose only documented name is `block_binding.prefix_mismatch_behavior`, inside the request's existing `thinking` object:

```json
"thinking": {
  "block_binding": {"prefix_mismatch_behavior": "drop_block"}
}
```

With `"drop_block"`, failing blocks are really removed, so the results show what enforcement costs.